Caseworkers at a housing office step away for long site visits and come back to find themselves signed out. Their organization owner, Nadia, wants to give them more time before that happens.

The setting involved is **Session idle timeout** in Claude for Government, which signs out inactive members. It sits under **Sessions and access** on the **Config** page, found under **Settings** in the web portal.

Nadia can review it there, but she cannot extend it past the value from above. The tenant (the agency's deployment) and each organization have the same Config page, each level starts from the one above it, and lower levels can only shorten this timeout. An owner who wants quicker sign-outs can set a shorter value for the organization. A value longer than the tenant's has to be raised with a tenant administrator.